**Q: My Zoom Scribe calls keep failing auth, and I've stared at the key and secret three times. They look fine. What else could it be?**

Credentials can look correct and still be rejected by Zoom AI Services Scribe, Zoom's file transcription service. The "Common Drift and Breaks" troubleshooting guide, part of the partner-built Zoom plugin in the anthropics/knowledge-work-plugins repository, lists four likely causes. You may have copied the wrong credential pair from the portal. The JWT (the JSON Web Token you authenticate with) may have expired. You may be mixing Build-platform credentials with non-Build Zoom app credentials. Finally, the key/secret pair may look valid but not be authorized for AI Services Scribe at all. Rereading the strings alone will not rule out all four.